**We need to shut off Claude Code Review company-wide for a while. Will I have to re-add all our repositories when we come back?**

You won't. Turn off the switch under **Review** in **Organization settings > Claude Ship** on claude.ai, which takes an Owner or Claude Ship admin. That turns Code Review off for everything, and your repository list is kept, so you can flip the switch back on later.

Before you count on spend stopping, check Claude Approvals. With the **Review** switch off, an Approvals policy is still able to start reviews that get billed. Edit the policy or turn off Approvals if you want those stopped as well.